`thinking` and `effort`, two entries under `capabilities` in the Claude Models API, each pair a top-level `supported` flag with finer flags. Under `thinking.types` are `enabled` and `adaptive`; under `effort` are `low`, `medium`, `high` and `max`. A true top-level flag does not mean every variant is available. The `thinking` entry for Claude Opus 4.8 (`claude-opus-4-8`) shows this:

```json
{"supported": true, "types": {"enabled": {"supported": false}, "adaptive": {"supported": true}}}
```